**Q: My plan is to send one subscription per person and collect several individual camera feeds from Zoom RTMS at once. That works, right?**

A: It did not as of the March 2026 notes in the RTMS manual WebSocket example of the partner-built Zoom plugin (anthropics/knowledge-work-plugins). RTMS supported only one individual participant video stream at a time, and a new subscription replaces the previous one. To receive that one feed, use `VIDEO_SINGLE_INDIVIDUAL_STREAM` in the video media handshake, then send `VIDEO_SUBSCRIPTION_REQ` (msg_type 28) on the signaling WebSocket, the RTMS control connection. It carries `user_id`, `subscribe: true` and `timestamp`, and is answered by `VIDEO_SUBSCRIPTION_RESP` (29).

```javascript
signalingWs.send(JSON.stringify({
  msg_type: 28, // VIDEO_SUBSCRIPTION_REQ
  user_id: userId,
  subscribe: true,
  timestamp: Date.now()
}));
```